A developer reports one odd response, and Hana, who operates the company's Claude apps gateway, must find that request in two logs and then describe it to the provider's support team. She has been matching timestamps by hand.

Claude Code 2.1.295 (October 8, 2026) added two identifiers that replace the guesswork. First, the gateway's successful inference responses gained a `request-id` header, so the `request_id` in Claude Code telemetry matches the gateway's audit log. Second, the gateway's `inference` audit event gained `upstream_request_id`, which holds the request ID from Amazon Bedrock, the Anthropic API or another upstream (a provider behind the gateway).

Hana takes `request_id` from the telemetry, finds the matching audit entry, reads its `upstream_request_id`, and quotes that value in the support case. The `request-id` header was added for successful inference responses.